One virtual machine reboots for patching, and a veterinary clinic's scheduling assistant loses contact with the appointment MCP (Model Context Protocol) server on the clinic network. The developer wants the link to Claude to depend on more than one host.

With MCP tunnels on Claude Platform (research preview, access by request), the thing to duplicate is the tunnel stack. That term means the two containers run inside the network to attach to a tunnel: the proxy, Anthropic's routing component, and cloudflared, Cloudflare's tunnel connector. A stack serves a single tunnel, and it can be replicated across hosts for availability.

If the clinic uses programmatic access, the mode in which credentials are provisioned automatically, a setup component also runs alongside the stack to supply them. The stack itself is still the proxy and cloudflared. It may also be called "the tunnel deployment" or simply "the stack".